**An error branch that never runs**

While building a film-location scouting assistant that clicks through property owners' booking sites, a developer noticed that Claude's browsing capability was marked as not eligible for HIPAA. He assumed the API might refuse such calls and wrote a handler for that refusal. The handler has never fired.

That is the expected behavior of the browser use tool, the client toolset through which Claude operates a browser that the application runs. It is declared in a Messages API request like this:

```json
"tools": [{"type": "browser_toolset_20260801"}]
```

The tool is not covered under HIPAA readiness, yet requests that include it are not blocked. No rejection arrives to signal the missing coverage, so the handler detects nothing. If he wants code to flag such requests, his application has to check its own `tools` array for this entry.